**`desktop_session_title_set`**

`desktop_session_title_set` is the event that delivers conversation titles in the OpenTelemetry export of Claude Desktop on third-party (3P). It arrives on `claude-desktop`, the desktop application's own stream, and carries the title of each task and Code session together with the Claude Code `session.id` to join on. The event is exported only when `otlpDesktopLogLevel` is `info` or `debug`. The title text is included only when `otlpContentCapture` includes `userPrompts`.